A chess-coaching site keeps a settings file describing each model it might offer for game analysis. One entry, Claude Fable 5.2, is still blank, and the developer was about to copy the values over from Claude Opus 4.7.

Some values carry over and others do not. Claude Fable 5.2 has a 1M-token context window, a 128K max output on the synchronous Messages API, and a default effort of `high` on the Claude API, all matching Claude Opus 4.7. Its price is $8 per million input tokens and $40 per million output tokens, compared with $5 and $25. Its thinking is adaptive and always on, meaning that the model decides how much to think, steered by effort. Its reliable knowledge cutoff, the date through which its knowledge is most extensive and reliable, is June 2026 rather than January 2026.